**Q: We'd like our lead-and-helpers Claude team to answer within about ten minutes. Is telling it "time matters" the right tool?**

With a specific target, a latency budget is the better fit. The Claude Cookbook notebook "Multi-agent teams under latency pressure and budgets" recommends the time-matters sentence for cases with no number in mind, and a budget when you want the team to pace itself against a latency target. The budget appears on the clock line that every agent sees before each turn, for example `[elapsed 252s / 600s]`, with no extra prompt text. In the notebook's Python code:

```python
result = await run_team(QUESTION, latency_budget_seconds=600)
```

Budgets suit longer tasks better than brief ones, where the team may overrun. The default model is `claude-fable-5-1`; the approach has not been fully tested on Claude Opus 5 and earlier.